**We're moving to Claude Opus 5.6 on Amazon Bedrock. Since it isn't Fable or Mythos, can I trust Bedrock's general feature list?**

Not on its own. Claude Opus 5.6 shares the endpoint restriction that applies to Claude Fable 5.2 and Claude Mythos 5.2: Amazon Bedrock offers it on `bedrock-runtime` only. Claude Sonnet 5.6 is in the same position. The restriction holds unless Anthropic's docs add Mantle for these models, so check whether that has happened. While they remain on `bedrock-runtime` only, read that endpoint's page to see which features Opus 5.6 and Sonnet 5.6 lack on Bedrock. One known behavior of the endpoint is that top-level `cache_control` returns a 400, so explicit cache breakpoints are needed there.